**Decision guide: should a request with client-side fallback stream?**

Client-side fallback is a beta SDK middleware for Claude Platform that resends a refused request to models from a list that you provide. It behaves differently in a stream in several ways, and those differences decide whether a given request should stream.

**Do you need the retry to continue through the list?** In a stream, the middleware cannot carry on without a credit token, and some refusals come with none. The stream can therefore finish on a refusal while untried fallback models remain. A streaming application needs a plan for that case: send the request again without streaming, or handle the refusal in its own code.

**Do your fallback entries carry their own settings?** A fallback entry is one item in the list, and it can override fields of the original request. During streaming, the TypeScript, C#, Java, and Ruby SDKs honor only the entry's `model` and `speed`. Every other setting on the entry is ignored. If you use one of those four SDKs and depend on another setting, either move the value onto the request or make the request non-streaming.

**Do you want to confirm the fallback credit?** The check is to read `usage.fallback_credit`, and it is done on a non-streaming response.

Whichever mode you pick, the response can tell you what happened. Its `model` field and its `fallback` blocks show which models ran.